A developer building an interactive fiction app estimates costs in a spreadsheet. Each turn resends the whole story to the Claude API, so her formula charges for storing the entire story again on every turn, and long sessions look unaffordable.

The formula overstates what prompt caching bills in a working loop. Prompt caching stores a prompt prefix for reuse, and writes bill only the delta past the highest cache hit. That delta is the content beyond the furthest point the request could read from cache. In a steady multi-turn loop, each request should read everything accumulated so far and write only what the last turn added.

Her spreadsheet should treat the earlier chapters as cache reads and apply the write premium only to the newest exchange. Real responses let her confirm this: `usage.cache_read_input_tokens` reports the read part and `usage.cache_creation_input_tokens` reports the written part.